**Q: Our customers deploy on different clouds. Which default model avoids per-platform surprises with `budget_tokens`?**

*Our product still sets a thinking budget, and I'd like a single default in the config template.*

Use Claude Haiku 4.5. It is the only model with extended thinking, the legacy budget-based mode, listed as available through the Messages API on every platform: the Claude API, Amazon Bedrock, Amazon Bedrock (bedrock-runtime), Claude Platform on AWS, Claude Models on Google Cloud (Anthropic managed and Google managed), and Microsoft Foundry (hosted on Azure and hosted on Anthropic).

Claude Opus 4.5 comes close but isn't listed on Amazon Bedrock or Azure-hosted Foundry. Claude Mythos Preview appears only on the Claude API, and the 4.6 models are deprecated wherever listed. Managed Agents is separate and doesn't accept a developer-set budget.